**Do network outages and API errors come through different exception families in the Anthropic PHP SDK? I'm designing our error logging.**

They share one parent. Whether the Anthropic PHP SDK can't connect to the Claude API or receives a 4xx or 5xx response, it throws a subclass of `Anthropic\Core\Exceptions\APIException`. For a connection that failed or timed out, call `getPrevious()` on the `Anthropic\Core\Exceptions\APIConnectionException` to get the underlying exception. That method returns `null` when no underlying exception exists, so read it null-safely:

```php
try {
    $message = $client->messages->create(
        maxTokens: 1024,
        messages: [['role' => 'user', 'content' => 'Hello, Claude']],
        model: Model::CLAUDE_OPUS_5_6,
    );
} catch (\Anthropic\Core\Exceptions\APIConnectionException $e) {
    error_log($e->getPrevious()?->getMessage() ?? 'no underlying cause');
} catch (\Anthropic\Core\Exceptions\APIException $e) {
    error_log($e::class);
}
```